**Q:** I ran the standalone Claude Science app on a remote server rather than on my laptop. What's the migration path to Claude?

**A:** Copy the data to your computer and add it from there. First stop the app on the server:

```
claude-science stop
```

Then, if your institution's data policies allow it, copy the **orgs** folder from the app's data folder on the server to your computer. The data folder is `.claude-science` in the home folder unless another location was chosen. Open claude.ai/move-claude-science, signed in to the account and organization that should receive the work, choose the copied folder, and select your projects.

On Team and Enterprise, an admin may need to allow adding work. Organizations with HIPAA compliance enabled can't add work after March 31, 2027.